**Learning a field from expert material**

Renee volunteered to write her animal shelter's first grant proposal and has no idea where to begin. Search engines return a mix of ads and contradictory advice.

Knowledge search in the Candid connector suits her question. It gives Claude access to Candid's expert knowledge base, which includes research reports, training materials, blog posts, and curated daily news. She can type:

```
I'm new to grant writing. What are best practices?
```

Claude searches Candid's learning and help sources for expert guidance, training materials, and relevant articles. The same capability serves trend questions: for "What are the latest trends in climate philanthropy?", Claude looks for recent articles and research, links the organizations mentioned, and synthesizes the findings. The connector is in beta and is available to all paid Claude plan users.